Marta runs a small pottery studio, and her Google Drive holds years of unsorted downloads, supplier invoices, documents that other people shared with her and stray screenshots. She keeps promising herself a free weekend to sort it all, and the weekend never comes.

Claude in Chrome, Anthropic's browser extension for paid subscribers, can take over the sorting. It scans the files in her Drive, creates a folder structure, moves files where they belong, and flags duplicates and old files for her to review. Marta's part shrinks to approving changes. She logs into Google Drive in Chrome, tells Claude to review her files and build a logical set of folders, and gets on with other work while it navigates the Drive. Afterward she looks over the results and decides what happens to the flagged items.